The `<session-context nonce="...">` tag wraps instructions and context for a session, for example a project's instructions and memory. It occurs inside a `text` block in Compliance API transcripts (Claude Enterprise only) from Claude Tag and the new projects experience. Usually it opens the first `user` message, and sometimes it is the whole message. The closing tag repeats the `nonce` attribute. Since a person can type the tag as well, seeing it does not prove who wrote the text.